`text_editor_20250728` is the text editor tool for Claude. Requests that use it are billed at the standard input and output token prices of whichever Claude model handles them, and the tool contributes a fixed number of extra input tokens on top of those base tokens. The amount depends on the model generation: 974 input tokens on Claude 4.7 and later models and on Claude Mythos Preview, and 745 input tokens on Claude 4.6 and earlier models.